**When the most frontier model stopped being the only answer at Block**

"Use the most frontier model 100% of the time" had been the answer ever since Block started applying LLMs to code, as far as Bradley Axen could recall. In October 2026 Axen, who heads AI capabilities there, said that had changed for the first time: smaller models now supply a lot of the detail on code changes, and frontier intelligence pays off most on big problems. He traced a big step change in workable problem size to one release, while allowing that Opus was also very good and that many models had begun narrowing the gap. The release was Claude Fable 5.